Passing schema validation does not prove that a streamed tool input is whole: input cut off by `max_tokens`, for example, may still validate. In `@anthropic-ai/sdk` versions earlier than 0.121.0, the TypeScript beta tool runner (`client.beta.messages.toolRunner` with `stream: true`) goes on to execute such a turn's tools. To prevent that, await `finalMessage()` for each turn and continue past a tool call only when `stop_reason` is `tool_use` or `pause_turn`.

```typescript
for await (const messageStream of runner) {
  const message = await messageStream.finalMessage();
  const hasToolUse = message.content.some((b) => b.type === "tool_use");
  const safe = message.stop_reason === "tool_use" || message.stop_reason === "pause_turn";
  if (hasToolUse && !safe) break;
}
```